**One codebase, two SDK namespaces**

An application has one module that builds spreadsheets with an Agent Skill and another that revokes tools when a user changes mode. The spreadsheet module needs nothing from the beta side of the Claude SDK, since Messages API skills requests go through `client.messages.create(...)`. The mode-switching module relies on mid-conversation tool changes, which are in beta. The types for its `tool_addition` and `tool_removal` blocks are found on `client.beta.messages`.